`ICustomImmersiveController` manages immersive view and scenes in the Zoom Meeting SDK. Its getter is `GetMeetingImmersiveController()`, and it has a Level 3 helper, a deeper object for specialized sub-features. `IZoomRealNameAuthMeetingHelper` handles China real-name authentication and is obtained with `GetMeetingRealNameAuthController()`. The Zoom plugin's singleton hierarchy guide lists both as Windows-only, and in both cases the getter's name differs from the interface's name.